A freelance programmer built a live-typing display for a tutoring site. His loop reads Claude's streamed reply piece by piece, and its final branch throws an exception on anything he did not list. He is planning an upgrade and wants to know whether that strict branch is safe to keep.

The relevant change is in version 12.59.0 (2026-10-20) of the Anthropic C# SDK. That release changed the client so that it yields server-sent events, the named events that make up a streamed response, even when it does not recognize the event name. From 12.59.0, such events can reach his loop. He should give the loop a fallback branch that logs or skips an unfamiliar event, so that the display keeps running when one arrives.